# Briefing: the schema of `anthropic_rbac_role`

**What it is.** `anthropic_rbac_role` is a data source in the Anthropic Terraform provider, which Anthropic distributes under the address `anthropics/anthropic`. The provider is beta pre-release software in public beta, and there may be breaking changes as development continues. This data source retrieves the details of one RBAC (role-based access control) Role.

**What goes in.** A configuration supplies `rbac_role_id`, a String containing the ID of the RBAC Role. No other argument is required.

**What comes back.** Everything else in the schema is read-only, and there are five such attributes:

- `id` (String) is the ID of the RBAC Role.
- `display_name` (String) is the name of the role.
- `source` (Attributes) says whether the role is built-in or custom.
- `created_at` (String) records when the role was created.
- `updated_at` (String) records when the role was last updated.

Four of the five are Strings, and `source` alone has a nested schema.

**How the times are written.** Both `created_at` and `updated_at` are datetime strings in RFC 3339 format. They answer different questions: the first marks the creation of the RBAC Role, and the second marks its most recent update. With the lookup below, the output reports the time of the last update.

```hcl
variable "rbac_role_id" {
  type = string
}

data "anthropic_rbac_role" "role" {
  rbac_role_id = var.rbac_role_id
}

output "last_updated" {
  value = data.anthropic_rbac_role.role.updated_at
}
```